An operations clerk at an online shop wants an agent to be told, at the start of each session, to compile the previous day's orders into a report. He has the sentence ready and needs to know where the words go in Terraform.

With the `anthropic_beta_deployment` resource of the Anthropic Terraform provider, opening instructions can travel as a user message in `initial_events`, the list of events sent to each session immediately after creation. A text content block lives at `initial_events.user_message.content.text`. That block is an object, and the words go in a string inside it that is also called `text`. The name therefore appears twice, as `text = { text = "..." }`.

```terraform
initial_events = [
  {
    user_message = {
      content = [
        {
          text = { text = "Compile yesterday's orders into report.md." }
        },
      ]
    }
  },
]
```